**Three timestamps that mislead: field notes on the Plugins API**

Reports built on the Claude Enterprise Plugins API often sort or alert by time. Three fields mean something narrower, or broader, than their names suggest. The API requires an Enterprise Admin API key and is not offered to Claude Console organizations or to organizations with HIPAA readiness enabled.

**A plugin's `updated_at` does not track access changes.** An installation setting controls who can use an organization-owned plugin. Removing one leaves the plugin's `updated_at` as it was. A poller that watches this field will miss the removal, which is recorded on the Activity Feed.

**A share's `granted_at` can move.** A share records whom the owner of a member-owned plugin has shared it with:

```json
{
  "type": "plugin_share",
  "plugin_id": "plugin_01Mr2wP7sU3aJ8vX5cY6nS9t",
  "target": { "type": "organization_member", "user_id": "user_01WCz9BvGLdMYRUMmcAxMWvW" },
  "granted_at": "2026-08-20T15:12:00Z"
}
```

The value is when the share was given, unless the owner later changed the share in claude.ai, in which case it is the time of that change. A column titled "first shared on" would therefore be wrong for edited shares. `GET /v1/organizations/plugins/{plugin_id}/shares` (scope `read:plugins`) orders its results by this field, descending, so a recently edited share can appear above one given later than the original grant.

**A marketplace's `last_sync_ended_at` does not imply success.** It marks the finish of the latest synchronization attempt whatever the outcome, so a failed attempt sets it too. For a connected repository that has not synchronized yet, the field holds the marketplace's creation time. For a marketplace that is not synchronized, it is `null`. An alert on stale content should read `sync_status`, the outcome of the latest synchronization, alongside it.